**`/code-modernization:modernize-review`**

```
/code-modernization:modernize-review <system> [flagged|p0|all]
```

This is the code-modernization plugin's own Claude Code command for reviewing business rules, meant for people without the live pane. It asks the same questions as the pane's review deck, but in pop-ups, and writes the same two files, `RULE_REVIEWS.json` and `RULE_REVIEWS.md`. It can keep a reviewer's own words as a `note`. The deck shows that note on the card, keeps it when recording a new verdict, and reads the file again before writing, so whatever the command recorded in the meantime is not lost.